A technology analyst hears that a chipmaker plans to hire more engineers and wants her forecast to show staffing apart from other research spending. The R&D (research and development) expense template in the initiating-coverage skill separates them. It appears in Step 3 of Task 2, Financial Modeling, in the equity-research plugin of Anthropic's financial-services repository. The row labels are:

```
Research & Development
R&D Headcount
R&D Comp per head
R&D Personnel Costs
R&D Other Costs
Total R&D
% of Revenue
```

The six rows under the header give R&D headcount, compensation per head, personnel costs, other costs, total R&D, and total R&D as a % of revenue. Each row runs across the template's columns from 2021A to 2029E, so she can compare historical headcount and pay with the projected years.